**Asking Claude about something discussed in Slack**

A request in claude.ai such as "Find the thread about the vendor contract renewal and summarize it" needs Claude to look through Slack. Claude can do so across the workspace's channels, direct messages, and files, building its answer on the results, when the Slack connector is on for the conversation. Members on Team and Enterprise plans who have connected Slack reach the switch through the **+** button at the message box's lower left, then **Connectors**, then **Slack**.